`/claude-api build-eval` and `/claude-api hillclimb` form a sequence for improving a Claude-powered app. The first flow delivers an eval script and a baseline number. The second iterates on the app against that eval and should begin only once both deliverables exist. When a developer starts `hillclimb` with no eval, the flow stops and routes them to `build-eval`, because iterating without an eval is just editing and hoping.